Partway through a long refactoring job, a backend developer notices that Claude Code compacts her conversation on its own. She wants to know what decides the moment, and whether entering an enormous number would postpone it indefinitely.

The setting behind this is the auto-compact window. It defines how full the context window can become before Claude Code compacts the conversation. She can change it with the `/autocompact` command, the `--autocompact` flag, the `autoCompactWindow` setting or the `CLAUDE_CODE_AUTO_COMPACT_WINDOW` environment variable.

An enormous number won't achieve what she hopes. No matter which of these methods she uses, Claude Code limits the window to the context window of the model in use. If her model runs with a 200K context window and she enters `/autocompact 500k`, the window in effect is still 200K.